**Does asking Claude Sonnet 5.5 for status hurt its work?**

No measurable change in task quality appears when Claude Sonnet 5.5 is prompted for status mid-turn, given two conditions: the request runs at `high` effort, and the model has a tool it can use to message the user. In that setup users hear from the model more often, and the longest gaps between messages shrink. The prompt behind this is the harness reminder, a turn-scoped system message (beta) placed after the latest tool results. Send no more than two or three when the turn stays silent.